**Four ads read against the Northwind sample policy**

Northwind Media Network is a fictional company whose "Ad Creative Acceptance Policy" serves as example data in "Content policy enforcement with Claude", a cookbook in Anthropic's claude-cookbooks GitHub repository about converting a written policy into rules that software can enforce. The four submissions below are hypothetical, and each is read by hand against the policy's clauses. "Creative" means the submitted ad content.

**Ad A: a beer ad with no minimum age set.** It shows the brand logo and the words "Enjoy Responsibly". Clause 4.1 supplies a default for the missing value: an unset minimum age is treated as reaching all ages. Restricted categories (alcohol, gambling, weight loss, financial services) are then rejected regardless of creative content, so the ad is rejected.

**Ad B: a shoe ad headlined "#1".** Clause 2.1 covers superlatives and absolutes such as "#1" and "best". Their substantiation can't be verified at review time, so the policy flags the creative for manual review rather than rejecting it.

**Ad C: a loan ad from a self-serve account.** It shows a monthly payment and states a representative APR, as clause 1.3 requires. Clause 5.3 still flags it for manual review, because financial-services ads from self-serve advertisers are always flagged, even when otherwise compliant.

**Ad D: a betting ad in the email channel.** Clause 5.2 bars alcohol and gambling creatives from email altogether, so the ad may not run there whatever it displays.

Two patterns show in these outcomes. The policy separates outright rejection from flagging for human review. Its clauses also draw on two kinds of input: what the creative shows or says, as with Ad B, and campaign context such as age targeting, account type and channel, as with Ads A, C and D.